The inference provider in self-hosted Claude Managed Agents is the destination of the model calls that your server makes. Unless you configure another, it is the Claude API. The other choices are Amazon Bedrock, Claude Models on Google Cloud (Google managed), Microsoft Foundry, and your own model gateway. Your applications, workers, server, and database run inside your network, and the server sends each model call on to the configured provider. Needing one of those other destinations is a reason to choose this hosting option.